When a new-email event reaches an MCP (Model Context Protocol) client, the client alone chooses whether to run the model on it; the server that sent the event cannot force that step. If the model does run, the agent can reason about the event and call tools, but no protocol rule ties a particular event to a particular tool. That wiring is left to the application layer. This division of responsibility comes from SEP-3415, the MCP Events extension created on 2026-10-05.